With `OTEL_LOG_RAW_API_BODIES=1`, Claude Code puts the Messages API request parameters (system prompt, messages, tools and so on) into its OpenTelemetry event as serialized JSON. The copy may be incomplete: it is cut at the content limit, which defaults to 60 KB, and extended thinking from earlier assistant turns is redacted. This inline copy is the `body` attribute of `claude_code.api_request_body`. A cut is flagged by `body_truncated` set to `"true"`, an attribute missing from untruncated events and from file mode.